**Q: I've got a pile of columns from an instrument export and no idea how to sort them into Allotrope documents. Is there a simple way to decide?**

The field classification guide of the instrument-data-to-allotrope skill, in the Bio-Research plugin of anthropics/knowledge-work-plugins, has a decision tree that asks what each field is about and names its Allotrope Simple Model (ASM) location. Hardware specs go to `device-system-document`, and software and files go to `data-system-document`. Sample ID, name, type and batch go to `sample-document`. Configurable instrument parameters belong in `device-control-aggregate-document`, while environmental conditions such as temperature and humidity belong in `device-control-document`. A direct reading, meaning raw instrument output, goes to `measurement-document`. Further branches cover computed values, timing and the operator.